**`claude ultrareview <PR number> --trust-workspace` for untrusted pull requests**

Running `claude ultrareview <PR number> --trust-workspace` from a branch you trust is how Claude Code reviews a `github.com` pull request you don't trust. Ultrareview, a research preview feature, clones the pull request in the cloud, so its branch never has to be on your machine. The flag trusts only your current folder, for that run alone, which is why the local branch should be one you trust. It needs Claude Code v2.1.309 or later.

```bash
claude ultrareview 1234 --trust-workspace
```